**Questions a product lead asks about Enterprise Frontier Safeguards on Google Cloud**

*Who can offer it?*
Platforms can. In this context a platform is a company that serves Claude to its own customers, called end customers, from a Google Cloud project. The offering described here is Enterprise Frontier Safeguards (EFS) on Claude models on Google Cloud (Google managed).

*Is it generally available?*
No. EFS is in beta, and Google Cloud's name for that stage is Preview.

*Where do retained prompts and responses end up?*
They go to a Cloud Storage bucket inside the platform's own project.

*What will be in that bucket?*
The Terraform configuration that creates the bucket includes this line:

```hcl
contents = "records_transcripts_cases"
```

With it, the bucket holds three kinds of data: records, which are encrypted copies of prompts and responses; Safety Cases; and readable text copies of flagged prompts and responses. The line should stay in place, because it is what allows the platform to review possible misuse.

*Can a problem with one customer be kept apart from the rest?*
Yes. Every end customer gets a separate user profile in the platform's Anthropic organization, and the platform attaches that profile's ID to each request it makes on the customer's behalf. An issue with one end customer can then be isolated from the others.

*How much setup recurs as the customer list grows?*
Setup has four steps. The first three, which begin with getting access and setting up storage, happen once. The fourth is repeated for every end customer.

*Is any traffic off limits?*
Traffic that includes protected health information (PHI) must not use EFS, and a Business Associate Agreement (BAA) with the cloud provider does not change that. A company that has a BAA with Anthropic cannot currently get EFS for its organization on this platform.